**Confirming nothing was dropped from a Mac export**

An admin who has copied a user's Claude Office add-in data off a Mac may want proof that nothing went missing. The test is a comparison of two numbers: the summed length of every `value` in the `Records` table, taken from the exported database and from the one still in Office's storage. Equal sums show a whole copy. This works because macOS keeps the add-in's stores as SQLite files. For exports written by the claude-for-msft-365-install plugin's `export-addin-data.sh`, the command to run on each `IndexedDB.sqlite3` is:

```bash
sqlite3 <path>/IndexedDB.sqlite3 'SELECT sum(length(value)) FROM Records;'
```